An install older than release 3.0.0 may not be covered by the MCP tunnel troubleshooting steps for Claude Enterprise, so look at the tunnel's page in claude.ai first. If the page has no **Connect tokens** section, or it displays a **Beta** badge or **Beta token**, the steps don't apply until 3.0.0. You then follow the procedure for upgrading from research preview or ask your Anthropic account team for help. A tunnel with any of those page markers is called a research preview tunnel.